"Replace placeholders in skills/standup-prep/SKILL.md" is a bad todo item to show a user, while "Learn how standup prep works at Company" is a good one. The bad item mentions placeholders, the `~~`-prefixed customization points in a plugin template, which Claude must never bring up with the user. Questions, summaries and todo items should instead use plain, nontechnical wording about what the plugin can do and which tools the organization uses. The pair of examples and the rule behind them appear in Anthropic's cowork-plugin-customizer skill, part of the cowork-plugin-management plugin.